Before a renewal call, an account manager at a software company wants to check on one client: the record, what is owed and what has happened lately. The only identifier in his notes is a Stripe ID, and his company's data lives on the Monk Finance Platform.

The Monk MCP server, a Claude marketplace plugin that connects AI assistants directly to a Monk instance, has five customer-related tools:

```
get_customer
list_customers
list_customer_balances
get_customer_activity
get_customer_by_stripe_id
```

Judging by the names, `get_customer_by_stripe_id` fits the identifier that he holds, `list_customer_balances` fits his question about what is owed, and `get_customer_activity` fits recent history. The remaining two, `get_customer` and `list_customers`, name a single customer and a list of customers. According to the Monk listing, permissions are enforced by security roles.